**One entry per server in `managedMcpServers`**

`managedMcpServers`, the Claude Desktop key listing an organization's managed MCP (Model Context Protocol) servers, takes one entry for each server. The release notes for v5.1231.0 (2026-11-10) stated that two entries with the same name make the whole list unreadable. The damage reaches beyond the duplicated server: no managed server starts at all, and plugins' MCP tools are blocked. Values that differ by operating system for a local server belong in the `platformOverrides` member of its single entry.